A developer at a small publishing house has spent years writing web backends. She now wants a Claude-powered editing assistant to read the house's manuscripts from a server she maintains, and she keeps thinking, "I just need something like a GET endpoint."

In the Model Context Protocol (MCP), the feature that matches her instinct is the resource. An MCP server uses resources to expose data to clients, and they play roughly the role that GET request handlers play in an ordinary HTTP server. They fit whenever a client needs to fetch information from the server, for example to support document mentions or to let someone browse files.

She defines resources on her MCP server for the manuscripts. The assistant's client can then request them and receive their data.